A developer ports a real-estate listing writer from the Claude API to Amazon Bedrock. He builds Bedrock model names by gluing one prefix onto every Claude API ID, and his generated name for Claude Haiku 5.5 doesn't match the listed one.

The Amazon Bedrock IDs for the latest models do not all share a prefix:

| Model | Amazon Bedrock ID |
| :-- | :-- |
| Claude Fable 5.2 | `global.anthropic.claude-fable-5-2` |
| Claude Opus 5.6 | `global.anthropic.claude-opus-5-6` |
| Claude Sonnet 5.6 | `global.anthropic.claude-sonnet-5-6` |
| Claude Haiku 5.5 | `anthropic.claude-haiku-5-5` |

A listing rule governs what appears. The listed ID is the one on Bedrock's bedrock-mantle endpoint. For a model that Bedrock serves only on its bedrock-runtime endpoint, the inference profile ID is shown in its place.

The developer should store these four strings exactly as written and stop deriving them from a prefix.